**A `400` caused by unquoted IDs in Confluence Cloud v2**

One cause of a `400` response from the Confluence Cloud v2 API is an ID written as a JSON number in the request body. Anthropic's confluence-api skill (claude-tag-plugins repository) records that the body below is rejected, because v2 IDs are numeric strings and the body fields have to carry them as strings:

```
{"spaceId": 123}
```

Putting the value in quotes satisfies the rule, which applies to v2 body fields such as `spaceId` and `parentId`.